# Questions and Answers: The REST Side of a Zoom Meeting SDK Bot

These answers follow the Meeting SDK Bot (Linux) guide in the partner-built Zoom plugin for Claude, found in anthropics/knowledge-work-plugins.

**Does a Meeting SDK bot use only the SDK?**
No. Two plugin skills are required. The Linux `zoom-meeting-sdk` skill covers joining, recording control and raw media access, while `zoom-rest-api` covers fetching the meeting schedule and the OBF token.

**What does the bot fetch before joining?**
It asks the Zoom REST API for the meeting's number, password and start time. It also requests a user's OBF token, which allows it to join "on behalf of" that user. In the guide's automatic join-and-recording flow, a ZAK token is the permitted alternative to an OBF token.

**Which credentials and scopes does that take?**
REST access comes from a Server-to-Server OAuth app or an OAuth app, with the scopes `meeting:read` and `user:read`. The scope `meeting:write` is optional and applies if the bot triggers meetings. On the SDK side, the prerequisites are Zoom Meeting SDK v5.15+ for Linux and Meeting SDK JWT credentials, an SDK Key and Secret.

**Is the REST API used after the meeting too?**
It is when you want assets that Zoom hosts, namely MP4, M4A or transcript files retrieved once the meeting ends. The guide assigns that job to the cloud-recording path, which depends on meeting or account cloud recording settings. The `recording.completed` webhook arrives through the `zoom-webhooks` skill, and `zoom-rest-api` then calls the recordings download API.